Isolating a plan from the rest of a Claude Agent SDK plan-mode response (`permission_mode="plan"`) takes one regular expression in Python, provided the prompt asked for `<plan>` tags. The captured group is stripped of surrounding whitespace, and missing tags, empty content or content of no more than 200 characters produce `None`. The Claude Cookbook's chief of staff notebook presents this logic as `extract_plan_from_text`, whose core is:

```python
import re

match = re.search(r'<plan>(.*?)</plan>', text, re.DOTALL)
if match:
    extracted = match.group(1).strip()
```